**Custom tools and `agent.custom_tool_use` on Amazon Bedrock**

A custom tool, in the Claude Managed Agents beta on Amazon Bedrock, is a tool that the API client runs rather than the agent. It is declared as an entry in the `tools` array of the Create Agent request, `POST /anthropic/v1/agents`. Calls to the tool reach the client as `agent.custom_tool_use` events, and each event says what the client does next.